Newly arrived on a retail company's cloud team, Sun-hee inherits several Anthropic Workspaces and wants to see which of the company's own encryption keys each one uses.

The `anthropic_workspaces` data source in the Anthropic Terraform provider reports this as `external_key_id` on each entry in `items`. It is the ID of the customer-managed encryption key (CMEK) configuration for the Workspace; when it is set, data stored for that Workspace is encrypted with the referenced key.

```hcl
data "anthropic_workspaces" "all" {}

output "keys" {
  value = { for w in data.anthropic_workspaces.all.items : w.name => w.external_key_id }
}
```

The data source only reads the value. Should Sun-hee later want a key on another Workspace, setting this field requires CMEK to be enabled for the organization, and key configurations are created with the External Keys API.